Anthropic's customer Q&A on PwC, titled "How PwC trained 400 consultants on Claude Code in a single session," reported that a 30,000-person training rollout was underway across PwC. PwC is a global professional services firm offering audit, tax and consulting services, and the Q&A is an interview with partner Ussama Baggili about the firm's use of Claude Code.